**What changes in my requests if I set a Claude key's Scope to Organization?**

Every Claude API request made with that key must then name a workspace in the `anthropic-workspace-id` header. **Scope** is one of the settings you choose when creating a Developer API key in the Claude Console, and it sets the workspace the key works in. For a key that serves one workspace, select that workspace. **Organization** is the choice when the key needs several, for example a script that sends some requests in one team's workspace and some in another's. In that case your code supplies `anthropic-workspace-id` on each request, not only the first.